Before his lab adopts a coding add-on, Arjun, a research software engineer, has two questions. Will its guidance follow current documentation, and how does it reach the lab's own traces and datasets? The lab uses Langfuse, the open-source LLM engineering platform for tracing, prompt management and evaluation.

The Langfuse plugin for Claude Code answers both. It automatically fetches the latest Langfuse docs, so Arjun does not have to supply them himself. To interact with the user's Langfuse instance, it uses `langfuse-cli`, the Langfuse command-line tool. Querying traces and datasets via the Langfuse CLI is one of the plugin's skills, and Arjun can try it by asking Claude in plain language: "Query my recent traces using the Langfuse CLI".